**Attributing sessions to a group's members**

Attributing sessions to the people in a group depends on who owns each session in the Claude Compliance API. A local session or a user-owned remote session names its person in `user.id`. An agent-owned remote session uses `started_by_user.id` for the human instead, and only when a human's ID was recorded. The value to compare is a `user_...` identifier that the remote session list, the chat list and the Activity Feed also accept as is. On a group member record, it appears as `user_id`.